Hostname selection on Google Cloud's Agent Platform (formerly Vertex AI) is something Claude Code does on the user's behalf. The user states a location in `CLOUD_ML_REGION`, whether global, multi-region or regional, and Claude Code works out the host that fits.

```bash
export CLOUD_ML_REGION=eu
```

For multi-region locations like the one above, the hosts that Claude Code chooses from include `aiplatform.eu.rep.googleapis.com` and `aiplatform.us.rep.googleapis.com`.